**Is GC AI basically an open-ended chatbot with a legal label, or is there more structure once I drop in a contract?**

There is more structure. A lawyer brings a legal question, issue, contract, or document into GC AI, the Claude-powered platform for in-house teams, and the system routes it through governed workflows designed for contract review, regulatory research, and internal legal guidance. Anthropic's case study notes that GC AI is built on agentic infrastructure, yet its focus is reliable, operational outputs over open-ended model interaction. The workflows can also embed the department's institutional knowledge: approved positions, risk tolerance, preferred language, and internal guidance. That keeps work consistent whether the team is reviewing a contract, drafting a document, or researching an issue.